Two older agents power a real-estate listing service: one on Claude Sonnet 4.6 (`claude-sonnet-4-6`) and one on Claude Haiku 4.5. An engineer wants to test how much each improves when another model supplies the plan, and needs the full roster of candidates.

He can run that comparison with the advisor tool (beta on the Claude API). The existing model stays as executor in the top-level `model` field, and the advisor it consults goes in the tool definition's `model` field. These two executors have the broadest choice of all, the same 17 advisors:

- Claude Mythos 5.2, 5.1 and 5
- Claude Fable 5.2, 5.1 and 5
- Claude Opus 5.6, 5.5, 5, 4.8, 4.7 and 4.6
- Claude Sonnet 5.6, 5.5, 5 and 4.6
- Claude Haiku 5.5

Haiku 4.5 is absent from that roster, so the test should leave it out of the advisor slot.